**Work items left in `stopping`**

A work item stuck in `stopping` is what a refused session leaves behind in the openshell-policy reference of anthropics/claude-quickstarts. Whenever the Managed Agents API hands out a session that an agentpolicy stop covers, the session is refused, and nothing frees the item by itself. Releasing it takes a force-stop of the item plus a `user.interrupt` to the session, which closes the refused tool call and lets the next message run. Both are done by `agentpolicy resume`. The operator's credentials (`ant auth login` or `ANTHROPIC_API_KEY`) authorize such calls for `resume`, `stop` and the reviewer; without any, each does the rest and says what it could not do.